**Ampolletta bundles several pieces, right? I assumed a plugin for showing usage limits would need a handful of components.**

No, it has just one. The Claude marketplace listing for Ampolletta, the plugin from GLP Labs that is described as keeping Claude's usage limits "always in view, in plain words", has a "What's included" list with a single entry. That entry is named `register.tsx`, and its component type is given as Hook. Nothing else appears on the list, so the hook `register.tsx` is the plugin's only listed component.